**Our logs show a profile ID on every outbound Claude request. Isn't that proof enough?** *There's a proxy in the middle that I don't manage.*

Counting end-customer requests without an ID in your logs is useful, but logs record what you sent, not what reached the Claude API. To test the full route, send the same request twice through each code path: once with a malformed user profile ID such as `not-a-profile`, and once with a real `uprof_` ID.

If the malformed one returns a `400` and the real one succeeds, the API is reading the ID on that path. If the malformed one succeeds, the API isn't reading the ID there.